**Q: Must I drop the review step when my Managed Agents job gets really large? We have roughly 900 product listings to audit.**

You can keep the review and change how the items are divided. A dynamic workflow run in Claude Managed Agents (beta) has a limit of 1,000, and reviewing every item adds about one more agent per item. At one agent per listing plus a reviewer for each, 900 listings comes to around 1,800 agents before anything is redone.

When a job with reviews could go over the limit, have each agent take several items instead of one. The agent writes the workflow from its `system` prompt, so put it there:

```text
In a run, give each agent five listings. Then have a second agent review every listing and look for what the first one missed.
```